A developer of a trivia game for iPhone set up App Attest authentication for Claude, then found it does not function in the Simulator, where she does most of her work. She also needs a plan for release.

Claude for Foundation Models, the beta Swift package that brings Claude into Apple's Foundation Models framework, separates the two stages. App Attest doesn't work in the Simulator, so developing without it calls for a Developer API key scoped to one workspace, obtained from the Claude Console:

```swift
let model = ClaudeLanguageModel(
  name: .sonnet5,
  auth: .apiKey(ProcessInfo.processInfo.environment["ANTHROPIC_API_KEY"] ?? "")
)
```

Shipping the game requires one of two other arrangements. She can use App Attest (`.appAttest`), which needs no back end, or a proxy on her own back end (`.proxied`). Both are chosen through the same `auth:` parameter.